Access Transparency borrows its list of covered APIs and features from zero data retention (ZDR): the two cover the same ones. The feature eligibility table in Anthropic's data retention guide marks them as ZDR eligible. Anything ZDR does not cover gets no Access Transparency record of human views by Anthropic personnel. Examples are the Files API, the Message Batches API and Anthropic-hosted stateful applications.